**How is the API key sent to List Slack Workspaces?**

*Auth for `/v1/organizations/claude_tag/slack_workspaces`: which header?*

`Authorization`, with the API key as a bearer token. The example request for List Slack Workspaces, the beta Claude API method that lists an organization's set-up Claude Tag Slack workspaces, does it this way:

```bash
curl https://api.anthropic.com/v1/organizations/claude_tag/slack_workspaces \
    -H 'anthropic-version: 2026-10-21' \
    -H 'anthropic-beta: experimental-claude-tag-2026-10-21' \
    -H "Authorization: Bearer $ANTHROPIC_API_KEY"
```

The header value is the word `Bearer`, a space, and the key. That line uses double quotes so the shell replaces `$ANTHROPIC_API_KEY` with the key stored in that environment variable. The method's documented 403 codes include `api_key_scope_missing` and `organization_level_scoped_api_key_required`.